**Comparison: three account-research skills in Crossbeam Skills**

Three skills in the Crossbeam Skills plugin for Claude turn Crossbeam's ecosystem intelligence, meaning information about a company's partners and their activity, into something a revenue team can read. As the plugin's Claude marketplace listing describes them, they differ in what they examine and in what they return.

| Skill | What it draws on | What it returns |
|---|---|---|
| `crossbeam-ecosystem-prospecting` | Your prospects crossed against partners' customers | A ranked, reasoned prospecting list |
| `ecosystem-powered-pipeline-prioritization` | A configured list of accounts, scanned for partner deal activity, overlap populations and recent partner movements | The accounts ranked by signal strength |
| `ecosystem-informed-account-brief` | Partner overlap, ecosystem relationships and recent partner activity signals | A structured account brief |

Two of the three produce rankings, and their starting points separate them. The prospecting skill begins from the partner ecosystem and identifies the prospects worth working now, giving a reason for each and naming the warm way in. The pipeline skill begins from accounts that have already been configured as a list, and its ordering reflects how strong the ecosystem signals are for each one.

The account-brief skill has a different kind of output, a structured document enriched with Crossbeam's ecosystem intelligence and signals. It shares an interest in recency with the pipeline skill: the brief includes recent partner activity signals, while the pipeline scan looks at recent partner movements.